**Fixing a typo in turn two**

A user of a tutoring app corrects a message they sent several turns ago, and the app overwrites it in the stored history. If the app calls a Claude model with preserved thinking, that overwrite invalidates all thinking blocks (Claude's returned reasoning) after it, and the Claude API can answer the next request with a 400 error. Regenerating the tool list or system prompt has the same effect, as does swapping old turns for a summary in place. Leave the earlier context untouched and rely on server-side context management and mid-conversation system messages.